Moving a vault secret's permitted location from request header to request body takes a single command in the road trip planner quickstart of anthropics/claude-quickstarts, without rotating the secret or redeploying. Two IDs are required. `$vault` comes out of `claude-lock.json`; `$nps` comes from `ant beta:vaults:credentials list --vault-id "$vault" --format jsonl`, narrowed by the `.auth.secret_name` field. The setting being flipped is `injection_location`, and the command is `ant beta:vaults:credentials update`:

```bash
ant beta:vaults:credentials update \
  --vault-id "$vault" \
  --credential-id "$nps" \
  --auth '{type: environment_variable, injection_location: {header: false, body: true}}'
```